`lastModified` is an optional string in the `Annotations` type of the Model Context Protocol (MCP) 2026-07-28 schema. It records the moment the resource was last modified and should be formatted as ISO 8601, for example "2025-01-12T15:00:58Z". The value can be, for instance, the last activity timestamp in an open file or the timestamp when the resource was attached.

```json
{ "lastModified": "2025-01-12T15:00:58Z" }
```